"Which dials can I turn to decide who gets in?" asks the developer of a lawn-care scheduling app. His GitHub Actions runs already log in to the Claude API with GitHub's signed identity token, and he suspects that more runs are accepted than he intended.

That login is Workload Identity Federation (WIF), and the dials are in the `match` block of the federation rule, the rule that determines which workflow runs can authenticate. He should tighten it to the smallest scope that still serves the job. Two fields offer four pins:

| Pin | Field | Value |
|---|---|---|
| One repository | `subject_prefix` | `repo:your-org/your-repo:*` |
| Deployment environment | `subject_prefix` | `repo:your-org/your-repo:environment:production` |
| Protected branch | `claims` | `"ref": "refs/heads/main"` |
| Owner | `claims` | `"repository_owner": "your-org"` |

`subject_prefix` is compared with the token's `sub` claim, which encodes repository and trigger. An environment pin should be paired with required reviewers on that environment in GitHub.